# Worked example: finding the version floor for a PHP project

A team running version 0.5.0 of the Anthropic PHP SDK (anthropic-sdk-php) lists five requirements and wants the lowest release that satisfies all of them. The method is to find the release that added each item and keep the highest.

**Requirement 1: call Claude through Foundry.** The Foundry client was added in 0.6.0 on 2026-02-19, together with the Bedrock and Vertex clients. The floor is now 0.6.0.

**Requirement 2: Claude Opus 4.6 with adaptive thinking and automatic caching.** All three came in 0.6.0, where automatic caching appeared as top-level cache control. That release also supported claude-sonnet-4-6 and speed mode, started warning when thinking is enabled for certain models, and brought a `$_ENV`-aware getenv helper. The floor does not move.

**Requirement 3: the SDK's tool runner.** Version 0.7.0 (2026-03-16) added it as a beta. Structured output helpers for messages shipped alongside it, and thinking-display-setting reached general availability. The floor rises to 0.7.0, and the team notes the beta status.

**Requirement 4: the Bedrock Mantle client for a second service.** The Bedrock client from 0.6.0 does not settle this, because the Mantle client was created in 0.11.0 on 2026-04-07. The floor becomes 0.11.0.

**Requirement 5: Claude Managed Agents.** SDK support arrived one day later, on 2026-04-08, in 0.12.0.

**Result.** The lowest version in which all five items had been introduced is 0.12.0. Dropping Managed Agents would lower it to 0.11.0, and dropping Mantle as well would lower it to 0.7.0. The calculation treats each requirement separately and shows only when the SDK added it.